**Q: We want Claude to audit our finished agent runs for security problems. Half of them are raw Messages API logs, though, so I assume a Managed Agents review recipe is useless to us?**

Messages API logs are covered. The Claude Cookbook recipe "Review your agents' sessions for security issues with Claude" (October 2026) accepts three kinds of input: Claude Managed Agents sessions, Messages API logs and Claude Agent SDK logs. It converts them into transcripts and flags what looks off in code. Claude then reviews each finished session inside a Managed Agents dynamic workflow, so Managed Agents is where the review runs, whichever of the three products produced the logs. The output is a ranked report with quoted evidence. The system is built for sessions that have already finished.